The Tunnels API token is an Anthropic API token used during setup of MCP Tunnels, the private beta feature that connects Claude to private MCP servers. It is generated at claude.ai → Organization Settings → Connectors → Tunnels API. Setup uses it to provision the tunnel and to register the customer's CA (certificate authority) certificate. The MCP Gateway, which routes requests to the MCP servers, does not need the token at runtime, so the token should be revoked when setup is finished.